Half a tool call has to be requested again. If the token limit on a Claude Messages API request runs out while a call is being written, the complete call comes from repeating the request with more room, for example 4096 tokens. For requests that don't use strict tools, the sign is a last block of type `tool_use` together with `stop_reason: "max_tokens"`. Strict tools call for a retry on any such stop, and requests with the Resumable Messages beta enabled follow that feature's steps. Python SDK, reusing the earlier `client`, `messages` and `tools`:

```python
if response.stop_reason == "max_tokens":
    last_block = response.content[-1]
    if last_block.type == "tool_use":
        response = client.messages.create(
            model="claude-opus-5-6",
            max_tokens=4096,  # Increased limit
            messages=messages,
            tools=tools,
        )
```